On most deployments, Jonas references an image by tag and lets the scheduler choose any node. He is about to do the same for the container that holds his Claude Code runners' Anthropic tokens.

The self-hosted Agent Proxy (public beta) needs tighter placement. To run it in a pod, its images are pinned by digest, and other workloads can't run on its node. Anthropic's example Deployment manifest, `agent-proxy-deployment.yaml`, references the image by registry and `sha256` digest, and targets a node pool that runs only the proxy through that pool's label and taint:

```yaml
nodeSelector:
  <pool-label>: <pool-name>
tolerations:
  - key: <pool-taint-key>
    operator: Exists
    effect: NoSchedule
containers:
  - name: agent-proxy
    image: <your-registry>/agent-proxy@sha256:<digest>
```

Jonas replaces `<your-registry>` and `<digest>` with his image's values, taking the digest from the last line of the `docker push` output. He fills in `<pool-label>`, `<pool-name>`, and `<pool-taint-key>` from the dedicated pool.